**Should my code guess a default when Claude forgets an argument?**

*`get_weather` requires `location`. When `claude-opus-5-6` calls it without one through the Claude API, I'm tempted to hardcode a city so the run continues.*

You can let Claude fill the gap itself. Reply to the invalid call with a `tool_result` that names the absent parameter and sets the error flag:

```json
{
  "role": "user",
  "content": [
    {
      "type": "tool_result",
      "tool_use_id": "toolu_01A09q90qw90lq917835lq9",
      "content": "Error: Missing required 'location' parameter",
      "is_error": true
    }
  ]
}
```

`claude-opus-5-6` can then call `get_weather` again with the missing information supplied. Put a limit on how many retries your loop accepts. If you are still in development, the better first move is to write more-detailed `description` values in the tool definitions and retry the request.